**Moving self-hosted Claude Managed Agents from Docker Compose to Kubernetes. Where does `compose.config.yaml` go in the cluster?**

That file name belongs to the Docker Compose deployment, where `compose.config.yaml` sits beside `docker-compose.yml` in the extracted archive and holds the server's settings.

On Kubernetes, the same role is played by a Helm value. The settings file is the `server.config` value of the server Helm chart, and you edit it in your values file. In both deployments the server reads its settings from a single YAML file. What differs is the place where you edit it: a file in the extracted archive for Compose, and the `server.config` value in your Helm values file for Kubernetes.